A language-learning app picks a backup model for declined requests according to its own rules, such as the learner's subscription plan and the lesson type. The developer wonders whether Claude Platform should take over this step.

Three approaches exist for a refused request. Server-side fallback (beta `server-side-fallback-2026-07-01`, Messages API) has the API retry on another model inside the same call. Client-side fallback has the SDK do the retry. It is the choice when the developer wants the SDK to retry, or when server-side fallback isn't available for the model or platform in use. The third approach is for the app to retry the refused request on another model itself, which fits when the choice of model depends on the app's logic.

Because this app's own rules decide which model comes next, the developer keeps the retry in the app's code.